A code reviewer notices that an example sign-in system signs all of its credentials with one key. He asks what stops someone from using an ordinary login credential to change a password.

In the sample `AuthSystem` shown as Claude Code's response in Anthropic's guide "Scaling agentic coding across your organization", each JWT carries a `type` field of `access`, `refresh` or `reset`. The helper `_verify_reset_token` rejects anything that is not `reset` with "Invalid token type":

```python
if payload['type'] != 'reset':
    return {'valid': False, 'error': 'Invalid token type'}
```

The `reset_password` method calls that helper first and turns a bad result into an exception:

```python
token_data = self._verify_reset_token(reset_token)
if not token_data['valid']:
    raise AuthenticationError("Invalid or expired reset token")
```

With a valid token, `reset_password` validates the new password, hashes it with bcrypt, stores it through `self.db.update_password`, and returns "Password reset successfully".